# Practice problems: Claude API token arithmetic

Claude API usage is priced per million tokens, with separate rates for input (what is sent) and output (what the model generates).

| Model | Input per 1M tokens | Output per 1M tokens |
|---|---|---|
| `claude-opus-5-6` | $4.00 | $20.00 |
| `claude-sonnet-5-6` | $2.00 | $10.00 |
| `claude-haiku-5-5` | $0.10 | $0.50 |

**Problem 1.** This Python SDK snippet estimates a cost before the request is sent. Where does 0.000004 come from?

```python
count_response = client.messages.count_tokens(
    model="claude-opus-5-6",
    messages=messages,
    system=system
)
estimated_input_cost = count_response.input_tokens * 0.000004
```

*Answer.* It is the input price of `claude-opus-5-6`, $4 divided by 1,000,000 tokens.

**Problem 2.** The snippet reports 25,000 input tokens. What is the estimate, and what does it leave out?

*Answer.* 25,000 × 0.000004 = $0.10. The figure covers input only. A 2,000-token reply from `claude-opus-5-6` would add $0.04 at $20.00 per million.

**Problem 3.** A production job that summarizes documents uses 30M input tokens and 3M output tokens a month. Compare Opus and Sonnet at those token counts.

*Answer.* On `claude-opus-5-6` the bill is $120 + $60 = $180. On `claude-sonnet-5-6` it is $60 + $30 = $90. Sonnet's rates are exactly half of Opus's on both sides, so the ratio holds for any mix of input and output. Sonnet is also the suggested model for high-volume production work of this kind.

**Problem 4.** Price 10M input tokens and 1M output tokens on `claude-haiku-5-5`.

*Answer.* $1.00 + $0.50 = $1.50.